**Attribute groups on `anthropic.messages.create`**

`anthropic.messages.create`, the OpenTelemetry span for a Messages request, has two shared groups of attributes. The request span attributes describe the HTTP request, for example `anthropic.request.id` and `http.request.method`. The token usage attributes count tokens, for example `gen_ai.usage.input_tokens` and `gen_ai.usage.output_tokens`. When the Anthropic SDK emits the span, as opposed to the Claude API, it also has the attributes of every SDK span for a request.